For a warehouse inventory agent that will run on Managed Agents through the Claude API, a developer must tell the operations team two things: which models can end a task by declining it, and how mature that behavior is.

The behavior is a classifier refusal, in which a safety check declines the request. For Managed Agents on the Claude API, its status is Beta, while the Messages API has it as Available. Nine models are listed for Managed Agents: Claude Fable 5.2, Fable 5.1, Fable 5, Opus 5.6, Opus 5.5, Opus 5, Sonnet 5.6, Sonnet 5.5 and Haiku 5.5. That is the Messages API's twelve minus Claude Mythos 5.2, 5.1 and 5.

On a refusal, the agent's turn ends and the session goes idle. The developer's code treats the turn as refused when the idle event's `stop_reason` or `stop_details` has the type `refusal`.